**Plan review: three corrections to a US Data Zone deployment of Claude in Microsoft Foundry**

A developer submitted this plan for Claude in Microsoft Foundry: "Find the Azure listing of `claude-opus-5-6` in the model catalog, click Default settings, and inference will stay in the United States." Foundry offers Claude under two hosting options, Hosted on Azure and Hosted on Anthropic, and the plan gets three things wrong about them.

*No separate Azure listing exists.* In the new Foundry portal, the catalog under Discover > Models shows each Claude model once, however many hosting options that model supports. Hosting is picked at deployment time through the Model version setting.

*The model does not fit the goal.* Claude Opus 5.6 is offered only as Hosted on Anthropic. Azure hosting and a US Data Zone deployment both call for a model hosted on Azure, so the plan must name a different model. A team that does want Claude Opus 5.6 should check its data retention requirement before deploying it.

*Hosting and geography are two settings.* Default settings configures the deployment as Hosted on Azure when a model is available in both options. Geography is controlled by Region scope, whose values are Global and Data Zone. Data Zone is for deployments hosted on Azure, and it creates a US Data Zone Standard deployment, which keeps inference within the United States.

The revised plan reads:

1. Select a model hosted on Azure from the catalog.
2. On the model card, choose Deploy, then Custom settings.
3. Expand Model version settings, open the Model version dropdown, and take the version labeled for Azure hosting.
4. Set Region scope to Data Zone, then select Deploy.